**I'm defining a struct for the items that come back when listing Managed Agents sessions on Bedrock. What are all the fields?**

Each entry in the `data` array of a List Sessions (Amazon Bedrock) response has twelve fields: `id`, `agent`, `archived_at`, `created_at`, `created_by_me`, `resource_arn`, `resources`, `status`, `title`, `type`, `updated_at` and `usage`. The `type` field is always `"session"`.

For your struct, four of them can be null: `archived_at`, `resource_arn`, `title` and `usage`. `agent` is an object, `resources` is an array, and `created_by_me` is a boolean that is true when the caller making the list request created the session. `status` is one of `"rescheduling"`, `"running"`, `"idle"` or `"terminated"`. The endpoint is `GET /anthropic/v1/sessions`, part of the beta API.